Why can't the legal-citation checker be given its own spending ceiling? That question came from a developer whose grant-writing assistant runs a lead agent with several helpers, one of which reads far more material than the rest. She had been hunting for a setting to limit that one helper.

No such setting exists. In a multiagent session of Claude Managed Agents (beta, header `managed-agents-2026-04-01`), every agent works in its own thread, a context-isolated event stream, and the session budget is a single cap that all threads share. Per-thread caps are not available. The heavy reader draws on the same allowance as everyone else.

What does differ per thread is the price: each thread's consumption is charged at the rate of the model that served that thread. When she sizes the session budget, she has to account for all threads together, each at its own model's pricing.